**I got the one-task tau2-bench smoke test running for the "Picking the Right Model" workshop. What am I supposed to do now?**

Open Claude Code in the `tau2-bench` directory and ask it to run the `eval-audit-and-sweep` skill. That is the next step given in `TAU_BENCH_SETUP.md`, the τ-bench setup guide for Anthropic's "Picking the Right Model" workshop at the Code with Claude conference, and it applies once the smoke test has passed. A pass means that the `tau2 run` process exited cleanly and printed the `Agent Performance Metrics` panel; an `Average Reward` of either 0.0 or 1.0 is fine. The skill audits an eval for reliability problems and sweeps it across models and inference parameters. Anthropic marks these workshop materials as not maintained.